**Textbook passage: why the `tools` list is treated as fixed history**

Every Claude API request that offers tools carries a `tools[]` array of definitions, each with a name, a description and an input schema. That array sits at the very front of the prompt prefix, and everything later in the conversation comes after it. Rewriting an entry while a conversation is under way has two costs. The prompt cache restarts, and the thinking blocks that the model produced in earlier turns become invalid. On Claude Opus 5.6, Claude Sonnet 5.6, Claude Fable 5.2 and Claude Mythos 5.2, a request that sends those blocks back gets a 400 on every account. Other models that run the check may reject it too.

Mid-conversation tool changes, a beta feature, let a revision be appended as a later message. Under the header `inline-tools-2026-09-15`, the application adds a system-role message to `messages[]`:

```python
{"role": "system", "content": [
    {"type": "tool_addition",
     "tool": {"type": "tool_definition", "definition": {...}}},
]}
```

Here `{...}` stands for the full new definition. It supersedes the earlier definition with the same name from that point forward, and `tools[]` remains exactly as first sent.

Three limits apply. Inline redefinition is offered on the Claude API, Claude Platform on AWS, Claude Models on Google Cloud (Anthropic managed) and Microsoft Foundry. The model must support mid-conversation tool changes: the four models named above do, and Claude Sonnet 5 does not. During the beta, the computer use and browser use tools cannot be defined inline, so they are declared in `tools` and added by reference.

An application that does not send this beta has no block that can alter a tool under its current name. It keeps each tool's text unchanged until the conversation ends and uses the revised wording in new conversations only.